Parents in a youth swim league rarely read the forty-page season handbook, so the league's webmaster wants a short version generated from the PDF. His Ruby code has already uploaded it, and the variable `file` holds the result of `client.files.upload`.

What remains is one Messages API call through the Anthropic Ruby SDK. The user message has two content blocks: a `document` block that points at the Files API upload by its ID, and a `text` block with the instruction.

```ruby
message = client.messages.create(
  model: :"claude-opus-5-6",
  max_tokens: 16000,
  messages: [{
    role: "user",
    content: [
      { type: "document", source: { type: "file", file_id: file.id } },
      { type: "text", text: "Summarize this document." }
    ]
  }]
)
```

The model here is `claude-opus-5-6`, written as a Ruby symbol. The Files API is out of beta, so on SDK 1.64.0 or later no beta header accompanies `client.files`.